**Q: The Enterprise Admin Console says my team downloaded our Claude Code settings, so our hooks are running everywhere, correct?**

A: Not necessarily. A download shows only that Claude Code received your settings. Confirming that hooks run is a separate check on each computer.

While **Report desktop usage to this organization** is on (**Organization settings > Desktop 3P > Telemetry & updates**), the console gives you two views. The Claude Code page shows how many members have downloaded your settings since the last saved change to your console settings, and a change to any group's policy counts as such a change. The Team table on the Desktop usage page shows the Claude Code version and time of each member's last download in the period that you choose on the page.